An AI use case that is already live without an assessment counts as a gap to be documented, and it is not to be waved through. When someone asks for a classification after deployment, Claude is told to name the request openly as retroactive triage. It should also check the use case registry for an entry that covers the deployed version before it classifies the case afresh. These instructions come from the "We're already doing this" edge case in use-case-triage, a skill in the ai-governance-legal plugin of Anthropic's claude-for-legal repository.